**Where zero data retention is the only option for Claude Opus 5.6**

Zero data retention is the sole way Claude Opus 5.6 is provided on Amazon Bedrock in AWS GovCloud (US). Access is limited to customers eligible for Enterprise Frontier Safeguards, yet configuring those safeguards isn't a step in obtaining it. A GovCloud (US) customer who wants the model should put the question to the AWS account team, which can say whether the account may use it in that environment.